# Worked example: preparing for a review with Receipts

A developer has a review coming up and wants to describe the last three months of Claude Code work. The developer uses Receipts, Anthropic's plugin that generates an impact report from a user's own session transcripts.

Plain `/receipts` would cover only the default 30 days, and `/receipts week` only 7, so the developer picks the 90-day window:

```
/receipts quarter
```

Before the developer sends anything, the receipts skill reads back the project names, since they are printed verbatim in the report. Seeing that the review concerns a single repository, the developer scopes the report down:

```
/receipts for myrepo
```

A custom window is also available, as in `/receipts 14` for the last 14 days.

The run leaves two files in the home directory and publishes nothing. The developer pastes the markdown report into the review document and attaches the self-contained HTML receipt, which offers an **Export CSV** button and prints to a clean PDF.

Each of the report's three parts has a use in the meeting. "What you shipped" supplies files and lines touched, commits carrying that work and PRs opened. "By project" supplies sessions, active days and each project's share of usage. "Framing for a manager" advises on presenting those figures without overclaiming.